# The Memories API for Claude Managed Agents: endpoints

The beta Memories API works on individual memories inside a Claude Managed Agents memory store. It has five operations, which create, list, retrieve, update and delete a memory, and every one of them sits under the path `/v1/memory_stores/{memory_store_id}/memories`.

Two operations act on the collection. A `POST` to the base path creates a memory, and a `GET` to the same path lists the memories in the store. The other three act on one memory, which is named by appending its `{memory_id}` to the path: `GET` retrieves it, `POST` updates it and `DELETE` deletes it.

```
POST   /v1/memory_stores/{memory_store_id}/memories              create
GET    /v1/memory_stores/{memory_store_id}/memories              list
GET    /v1/memory_stores/{memory_store_id}/memories/{memory_id}  retrieve
POST   /v1/memory_stores/{memory_store_id}/memories/{memory_id}  update
DELETE /v1/memory_stores/{memory_store_id}/memories/{memory_id}  delete
```

Creating and updating share the `POST` method, so the presence of `{memory_id}` in the path is what separates them. Listing and retrieving share `GET` and differ in the same way.

How much a response carries depends on the view, a type named `BetaManagedAgentsMemoryView` with the two values `"basic"` and `"full"`. The view decides whether a `memory` or `memory_version` in the response includes its `content`. Its default varies by operation: retrieve operations default to `full`, while list, create and update operations default to `basic`. Choosing `full` on a list operation comes with a cap of at most 20 items per page.